The Kiteworks MCP Server, a Claude marketplace plugin that connects AI assistants to a Kiteworks instance through the Model Context Protocol (MCP), names OAuth 2.1 Security among its key features. The listing specifies which OAuth 2.1 flow the server uses, describing it as "Authorization Code flow with PKCE."